Producing a professional equity research update on a company's quarterly results is the job of one command in Anthropic's anthropics/financial-services repository on GitHub. A user supplies two things, as the argument hint `[company name or ticker] [quarter, e.g. Q3 2024]` indicates. The command that takes them is the earnings command of the equity-research vertical plugin, whose file is `plugins/vertical-plugins/equity-research/commands/earnings.md` and whose heading reads "Earnings Analysis Command".